**Q: Filtering by activity tag in the TRES swap repricing skill is harmless, right? I figured it applies a SWAP filter by default anyway.**

Neither part holds. In the tres-asc845-swap-reprice-skill of the TRES Finance plugin for Claude Code, activity tags are optional, and when none are given, all activities are included. When a user does choose tags, the skill passes them on its TRES query to keep only transactions with those classification activities:

```
tx_Classification_Activity_In: ["STAKING LOCKUP", "SWAP"]
```

The filter has a side effect: transactions with `classification: null` are excluded whenever it is used. Because of this, the skill applies `tx_Classification_Activity_In` only when the user explicitly requests it. A user may select none, one or many tags.